# Why a Reminder Request Needs Custom Tools

The Claude Academy course "Claude with Google Cloud's Vertex AI" introduces tool use through a practical project: teaching Claude to set reminders for future dates. A custom tool is a capability that the developer builds and makes available for Claude to call. The target conversation is short. A user writes, "Set a reminder for my doctor's appointment. It's a week from Thursday," and Claude replies, "OK, I will remind you."

That exchange is harder than it looks. Claude has some built-in knowledge of dates and times, but the course describes limits on that knowledge. It states them for Claude in general and does not tie them to one model version.

The first limit concerns the present moment. With no tool to consult, Claude might know today's date, but it does not know the exact time.

The second limit concerns arithmetic. Adding an amount of time to a date is something Claude does not always do well unaided, and the weakness is most noticeable when the answer lies many days in the future.

To support the full request, the project builds three custom tools that work together:

1. **Get the current date time**, which tells Claude when "now" is.
2. **Add duration to date time**, which performs the date math.
3. **Set a reminder**, which creates the reminder itself.

The first tool addresses the missing clock, and the second addresses the unreliable addition. The course implements the tools one at a time. It begins with the date and time tool to show how tool calling works, then builds up to the more complex functionality.